While preparing for a review with a recently widowed client, an advisor named Owen sees an estate finding in his prep material and wonders whether the tool will tell him what the law requires the client to do.

It won't. The `/pre-meeting` skill in Anthropic's Claude for Financial Advisors plugin pulls estate and tax status from the estate platform (Wealth.com), but legal advice is out of its scope. Claude is told to flag estate and tax findings for the advisor to evaluate, along with the household's attorney or CPA where relevant. The findings are not acted on within the skill. Owen gets the item brought to his attention and decides how to raise it and whom to involve. The plugin describes itself as educational and operational support for advisors, "not investment, legal, or tax advice."